**Account deactivated (Claude for Government sign-in page)**

The **Account deactivated** page is one of the sign-in error pages in Claude for Government. It means that the person's account or their directory entry is deactivated. To restore access, a tenant administrator reactivates the person. If the administrator can't reactivate them, the next step is to contact the agency's Anthropic representative.